The engineering lead at a small travel company wants one agent that does a single job today, and perhaps a chain of cooperating agents next year. He would like both to run in the cloud without his team building what sits underneath them.

Claude Managed Agents is Anthropic's suite of composable APIs for building and deploying cloud-hosted agents at scale, and it is meant for everything from single-task runners to complex multi-agent pipelines. It pairs two things. One is an agent harness managed by Anthropic, the layer that decides when to call tools, how to manage context and how to recover from errors. The other is production infrastructure for state, memory, permissions and scheduled execution. His single-task agent and his later pipeline both fall within the range that Anthropic describes.